**Forcing a tool on the final turn of a chat**

*Beginner here. For the last step of my Claude API agent I change `tool_choice`, add `stop_sequences` and raise `max_tokens`. The history I resend contains thinking blocks. Must these settings match the earlier requests?*

They don't need to match. Replayed thinking blocks go through the preserved-thinking prefix check, which asks whether the conversation ahead of each block is unchanged. Today the compared prefix excludes `max_tokens`, `temperature` and the other sampling parameters, `stop_sequences` and `tool_choice`, so each can differ from one request to the next without failing the check. Keep `tool_choice` and `tools` apart in your mind: the tool set is compared, as a set keyed by name, while `tool_choice` is not.